Suppose a user asks an application about today's weather, and the answer lives behind an outside API. With the Claude API, the developer can offer Claude a function for that lookup, or enable a function that Anthropic supplies. Reading the user's request alongside the tool's description, Claude determines whether to call it and returns a structured call. The developer's application executes calls to client tools, and Anthropic executes calls to server tools. This capability is named tool use, and it is also known as function calling.